# How to connect a chat window to a TypeScript Agent SDK session

With streaming input, the Agent SDK keeps one session open while your application sends it several messages. In TypeScript, those messages come from an async generator passed as the `prompt` of `query()`. A small queue links that generator to a chat interface.

1. Write `pushMessage()`, and have the interface's input handler call it with every message the user sends.
2. Write `closeInput()`, and call it when the user closes the chat.
3. Write the generator `userMessages()`, and pass it to `query()` as the `prompt`.

```typescript
import type { SDKUserMessage } from "@anthropic-ai/claude-agent-sdk";

const pending: string[] = [];
let wake: (() => void) | null = null;
let closed = false;

function pushMessage(text: string): void {
  pending.push(text);
  wake?.();
}

function closeInput(): void {
  closed = true;
  wake?.();
}

async function* userMessages(): AsyncGenerator<SDKUserMessage> {
  while (true) {
    const text = pending.shift();
    if (text !== undefined) {
      yield { type: "user", message: { role: "user", content: text }, parent_tool_use_id: null };
    } else if (closed) {
      return;
    } else {
      await new Promise<void>((resolve) => (wake = resolve));
      wake = null;
    }
  }
}
```

Each pass through the loop takes one of three branches. Queued text is yielded as a user message. An empty array in a closed chat makes the generator return. An empty array in an open chat parks the generator on a promise whose resolver is stored in `wake`, and either function can release it.

Read Claude's output with `for await (const message of query({ prompt: userMessages() }))`. That loop delivers the messages of each response in order. It finishes after the result message that ends the last response, once the generator has returned, which is why `closeInput()` is needed.

A user may type while Claude is still answering. Messages pushed during a response can share a single response. Set the message's `priority` field to choose when Claude reads such a message.